While writing tests for a shipping-container rental company's Claude review service, a developer fed it made-up future values and found no agreed answer for what the code should substitute.

Inference hooks, available to Claude Enterprise organizations only, fixes those substitutes for an AI security server, the HTTPS service that returns allow or deny verdicts on the frames Anthropic sends. The protocol can add values later, and each of these cases has a defined fallback:

| Unrecognized item | Treat it as |
| --- | --- |
| `source.client` value | `null` |
| `reason` value | `null` |
| `sensitivity_labels` object `type` | `not_checked` |
| `content` object `type` | `not_sent` |

The developer can write one test for each row, asserting that the service applies the fallback and still returns HTTP 200 with a verdict. Rejecting the request over the new value is never correct.